# Briefing for administrators: what two Inference hooks settings send to your server

Before you change a setting, it helps to know what traffic it creates for the developers of your AI security server. That server is the HTTPS service your Claude Enterprise organization runs to answer Anthropic with allow or deny; Inference hooks aren't available to other organizations.

| Setting | Event added | Trigger | Timing |
| --- | --- | --- | --- |
| **Validate tool calls** | tool call frame, `"type": "tool_call"` | a model response that contains tool calls | before any of the calls runs |
| **Check files** | file frame, `"type": "file"` | a file covered by a file check | before the file is stored |

Each frame arrives as a signed `POST`, and in both cases Anthropic waits until the server responds or the verdict timeout elapses. Without the matching setting on, the organization doesn't get that frame.

Ask the developers three questions before switching either one on:

1. **Does the server branch on the top-level `type` field?** That field is how `"prompt"`, `"tool_call"` and `"file"` events are told apart.
2. **Does it work with only a subset of events?** An organization can receive some kinds of frame and not others, so logic that expects all three is fragile.
3. **What happens with input it doesn't know?** A `type` value outside those three has to be handled gracefully. The prompt frame's `metadata` field calls for similar tolerance: this reserved string-to-string map is sent empty today, and the server should need nothing from it and accept it absent, present or carrying any keys.